A security architect at an online retailer suspects that the worst bug in his checkout system is not in any single file. User input arrives in one module, passes through two others, and only becomes dangerous at the end. His current scanner has reported nothing.

This is the kind of case that Anthropic says Claude Security addresses. According to Anthropic, the product, whose scans run on Claude Mythos 5.1, reasons through code like a skilled security researcher. It scans code in parallel, understands context, and traces data flows across files, meaning that it follows a value as it moves from one part of the program to another. Anthropic says this lets Claude Security identify complex, multi-component vulnerability patterns that traditional scanners might not detect. After finding such an issue, it suggests a fix for the architect's team to review.